The address `app-promoters.m2agent.co` is the one reached by a connector called M2immoneuf. That connector ships together with two skills, `consulter-le-catalogue` and `comparer-programmes-et-lieux`, in a single plugin for finding French new-build homes and land from M2's partner developers. The Claude marketplace lists this package of one connector and two skills under the name M2Immo.